Replaying assistant turns (the model's side of a conversation) in the form the API sent them became the behavior of ClaudeForFoundationModels on 2026-09-09. It arrived together with the move to Xcode 27 beta 5, and the release notes flagged the pair as a breaking change. A developer upgrading from 0.1.4 crosses this change on reaching the release that introduced it, which was version 0.2.0 in the anthropics/ClaudeForFoundationModels repository.